Sorting a team's retrospective notes into themes and drafting every participant's action items are two tasks that Claude can take on during a retro, according to Anthropic's Claude changelog. Everyone contributes notes to one common board, and Claude works from what they added. This retro workflow is one of the uses given for Claude Whiteboards, which launched in beta on November 10, 2026.